**The `canceling` state of a Message Batch (Claude API)**

`canceling` is the state that a Message Batch, a batch of Message creation requests in the Claude API, enters once its cancellation is initiated. Cancellation is started through the Cancel a Message Batch endpoint:

```
POST /v1/messages/batches/{message_batch_id}/cancel
```

While the batch is `canceling`, the cancellation is not yet final. The system may complete any in-progress, non-interruptible requests before finalizing it.